**A history filter that misses one block type**

Imagine code that saves a Claude API conversation by copying only the blocks whose type is `text` or `thinking`. It overlooks a second form in which Claude's reasoning comes back, and later requests need that form too. The missing type is `redacted_thinking`, the redacted thinking block. The safe approach is to save every assistant turn whole and resend it as it came, so that `thinking` and `redacted_thinking` blocks both return to Claude.